"Whose machines will the shell commands run on, and whose setup guide do I follow?" asks a developer at a podcast network. The company calls Claude through Amazon Bedrock and wants an agent that trims audio and writes show notes.

Claude Managed Agents, in beta on Amazon Bedrock, suits that job, and on this route AWS operates the service. The agent's built-in tools run in the network's own AWS account or on a machine of its own. The setup instructions to follow are in AWS's documentation. The developer should take care not to confuse this route with Claude Platform on AWS, which has a similar name and a different operator: there, Anthropic runs the Managed Agents service.